`OfWebFetch` in Go and `.addConfig(...)` in Java are where a `web_fetch` override is supplied for `configs`, the per-tool list in the Claude Managed Agents agent toolset. Java passes a built `BetaManagedAgentsWebFetchToolConfigParams`. Go sets an arm of `BetaManagedAgentsAgentToolConfigParamsUnion` to a pointer; the other arms are `OfBash`, `OfRead`, `OfWrite`, `OfEdit`, `OfGlob`, `OfGrep` and `OfWebSearch`. The `...` marks the settings you fill in.

```java
.addConfig(BetaManagedAgentsWebFetchToolConfigParams.builder()...build())
```

```go
BetaManagedAgentsAgentToolConfigParamsUnion{OfWebFetch: &anthropic.BetaManagedAgentsWebFetchToolConfigParams{...}}
```